**`update` on a plugin: one method, two directions**

`client.organization.plugins.update` (Python SDK, Claude Enterprise Plugins API) sets the served version, meaning the version members get. The ID you pass determines the direction. An earlier version rolls the plugin back, and a newer one promotes a build that was stored without being served.

```python
plugin = client.organization.plugins.update(
    "plugin_01Hq3vX8kZcN2mB7pR4tY9wL",
    served_version_id="pluginver_01Jd5sK2nQ8wE4rT6yU1iO3p",
)
```

Here `client` is `anthropic.Anthropic()`. Only organization-owned plugins qualify, and a member-owned plugin returns `403`. Each success pins the plugin to the chosen version, and neither the API nor claude.ai can unpin it afterward.